When a person wants Claude to look back through conversations they had earlier, the plan they are on matters. On a paid plan, Claude is able to search those past chats. This ability sits alongside Claude's memory, which is the set of notes Claude keeps from one chat to the next, and it is the paid plans that include searching past chats.